**I've used Smarter Drafter forms for years. Am I right that going through Claude gives me the same document I'd get by filling in the form by hand?**

Yes. With the Smarter Drafter MCP, the work is divided between two parties. Claude collects the information from you and selects the template. Smarter Drafter produces the document itself, and according to the plugin's Claude marketplace listing it always does so deterministically, with a result "identical to completing the form manually." Claude changes how the answers are gathered, replacing the form with a conversation, while generation stays with Smarter Drafter's assembly engine.